Between songs, a community radio presenter consults a Claude-based assistant loaded with the station's long music archive notes. Lookups come roughly half an hour apart, and the developer notices that `response.usage.cache_read_input_tokens`, the count of tokens served from cache, shows nothing being reused.

The lifetime of the cached text is the thing to check. In Claude API prompt caching, `{"type": "ephemeral"}` without a `ttl` key gives the entry the default time-to-live (TTL) of 5 minutes. Adding `"ttl": "1h"` sets it to 1 hour, which covers a half-hour gap. In the Python SDK:

```python
import anthropic

client = anthropic.Anthropic()
response = client.messages.create(
    model="claude-opus-5-6",
    max_tokens=16000,
    system=[{
        "type": "text",
        "text": archive_notes,
        "cache_control": {"type": "ephemeral", "ttl": "1h"}
    }],
    messages=[{"role": "user", "content": "Who produced this track?"}]
)
```

A longer TTL does not rescue a request whose prefix has changed, because any altered byte invalidates what comes after it.